Suppose a team plans to switch its Claude app to a newer model and builds an eval first with `/claude-api build-eval`, so it can tell whether the change helps. The eval and baseline score are ready, but the app has not been moved. The step that remains is the move itself, and the claude-api skill handles it through `/claude-api migrate`.